# Decision guide: which sign-in fits you in the Claude Code extension for VS Code

The Claude Code extension for VS Code accepts four kinds of access: a claude.ai subscription, a Claude Console account, a third-party provider, or a Claude apps gateway run by your organization. The editor itself must be VS Code 1.94.0 or later. For an Anthropic account, the prerequisite is a Claude plan that includes Claude Code, or a Console account for paying by API usage.

| Your situation | What to choose |
|---|---|
| You have a Pro, Max, Ultra, Team, or Enterprise plan | The **Claude.ai subscription** button |
| You pay for API usage through Claude Console | The **Anthropic Console** button |
| You pay for API usage and prefer not to create an API key | The **Anthropic Console (no API key)** button, if the screen shows it |
| You reach Claude through Amazon Bedrock, Google Cloud's Agent Platform, or Microsoft Foundry | Third-party provider setup |
| Your organization runs a Claude apps gateway | Gateway sign-in |

The buttons in the first three rows are on the chat panel's sign-in screen, and each one hands you to your browser to finish.

Two consequences are worth weighing before you choose. First, the regular **Anthropic Console** button causes Claude Code to create an API key in your Console organization at sign-in. The no-key variant avoids that, but it can be used only when its button appears.

Second, the third-party route leaves out features that depend on a claude.ai account. Plan usage bars, voice dictation, and resuming cloud sessions are examples of what you won't have when the extension runs on Bedrock, Agent Platform, or Foundry.